**The (WG only) marker in the MCP charter template**

**(WG only)** is a label on some sections of the group charter template of the Model Context Protocol (MCP). A section that carries it is required in the charter of a working group and optional in the charter of an interest group. The label does not bar interest groups from using the section. An interest group can fill it in or leave it out, whereas a working group has to include it.